Corrections to restored records come before any sandbox runs, so a restore of self-hosted Claude Managed Agents brings up the server of the backup's release by itself. Check the version first: releases earlier than 0.16.0 have earlier service and command names, which you use for this step and every later one. On Docker Compose, naming the one service limits what starts:

```bash
docker compose up --build -d cma-server
```

On Kubernetes, deploying only the server chart from the top directory of the old archive has that effect:

```bash
helm upgrade cma-server kubernetes/server/chart --namespace cma-server -f cma-server-values.yaml --wait
```